**What is that `array_find` line doing in the Claude PHP examples? Looks like overkill for printing a reply.**

It picks out the block that holds the text. A message returned by the Anthropic PHP SDK keeps its content blocks in `$message->content`, and the reply text sits in a block of class `\Anthropic\Messages\TextBlock`.

```php
$textBlock = array_find($message->content, static fn ($block): bool => $block instanceof \Anthropic\Messages\TextBlock);
echo $textBlock?->text;
```

The arrow function tests each block with `instanceof`, so the text block is located by its class and not by its position. The second line prints the block's `text` property, and the nullsafe `?->` keeps that line from failing if no `TextBlock` was found. Here `$message` is the result of `$client->messages->create(...)`.